**Analysts are complaining that one attestation shows up in our SIEM dozens of times. The job polls every 5 minutes. What did I miss?**

Deduplication, most likely. A scheduled read of Security posture activities from the Compliance API Activity Feed re-reads a fixed look-back window of 4 hours on every run so that late-arriving activities get picked up. Consecutive runs therefore overlap and return many of the same activities.

Deduplicating on the activity's `id` is a required step:

```text
for activity in page.data:
  if activity.id is not in stored_ids:
    store(activity)
    add activity.id to stored_ids
```

To test the fix, have someone attest to a control, run the loop until it stores the new activity, and run it again. The second pass should not store it.